Claude API access tokens can fail under the restrictions on Claude Managed Agents (beta) cloud sandboxes with `limited` networking, as can other Claude credentials. The restrictions make the Claude API reject certain calls that come from these sandboxes, and API keys are only one kind of credential involved. A restricted call made with a token or another Claude credential may therefore be rejected too.